An office-supply reseller has an automation engineer, Hana, whose lead agent delegates price research to several worker agents. She wants every worker to add findings to one common order, yet each must click around the web without disturbing the others.

The explicit-handle pattern in SEP-2567, the Model Context Protocol (MCP) proposal created 2026-03-11 and now Final, fits her case. A handle is an ID that a server's creation tool returns and later tools accept. The steps are:

1. The orchestrator (Hana's lead agent) calls `create_basket()` once.
2. It passes the resulting `basket_id` to each subagent.
3. Each subagent separately calls `create_browser()` and receives its own `browser_id`.

The basket is shared because everyone holds the same ID, and the browsers stay apart because each worker holds a different one. The model makes that choice for each piece of state, where a session would impose one scope on everything.